# Availability questions about Claude's progress updates

**What is being made available?** Progress updates are Claude's brief notes between tool calls. Their display setting, `thinking.display` with the value `"updates"`, is in beta and uses the `thinking-display-updates-2026-08-18` beta.

**Which models support it?** Nine do, across four families:

- Fable: `claude-fable-5-2`, `claude-fable-5-1`, `claude-fable-5`
- Mythos: `claude-mythos-5-2`, `claude-mythos-5-1`
- Opus: `claude-opus-5-6`, `claude-opus-5-5`
- Sonnet: `claude-sonnet-5-6`, `claude-sonnet-5-5`

**Which platforms carry it?** The status is beta on all of these: the Claude API, Amazon Bedrock, Amazon Bedrock (bedrock-runtime), Claude Platform on AWS, Microsoft Foundry, and Claude Models on Google Cloud in both the Anthropic managed and Google managed forms.

**Does any platform take the beta differently?** Amazon Bedrock (bedrock-runtime) expects it in the request body, inside the `anthropic_beta` array:

```json
{
  "anthropic_beta": ["thinking-display-updates-2026-08-18"]
}
```

This fragment shows only that one field, not a complete request.

**Can an agent on Managed Agents use the setting?** No. It exists only on the Messages API. A Managed Agents agent lacks a `thinking` field, which leaves no place for a display value. Session events are the way to track what such an agent is doing.

**Is the feature eligible for zero data retention?** Yes, progress updates are eligible for zero data retention (ZDR). Restrictions apply to Covered Models.